**Q: Didn't Thomson Reuters report measured gains from fine-tuning Claude 3 Haiku when the Bedrock feature launched?**

Not quite. In Anthropic's July 10, 2024 announcement, Thomson Reuters said it had already seen positive results with Claude 3 Haiku, but the gains from fine-tuning were still expectations. Joel Hron, its Head of AI and Labs, said that by optimizing Claude around the company's industry expertise and specific requirements in Amazon Bedrock, "we anticipate measurable improvements that deliver high-quality results at even faster speeds." Thomson Reuters is a global content and technology company serving professionals in legal, tax, accounting, compliance, government and media.